A database administrator writes a Python terminal tool that asks Claude Opus 5.6 for migration plans. The terminal stays silent until the answer begins, and he wants it to print what Claude is working on first.

Thinking titles, a beta Messages API feature, stream those status lines. With the Python SDK, he opens a beta stream, passes the beta name, and sets the display to `"titles"`:

```python
client = anthropic.Anthropic()

with client.beta.messages.stream(
    model="claude-opus-5-6",
    max_tokens=16000,
    betas=["thinking-display-titles-2026-12-01"],
    thinking={"type": "adaptive", "display": "titles"},
    messages=[
        {
            "role": "user",
            "content": "In five steps, plan a no-downtime move of a 2 TB orders table.",
        }
    ],
) as stream:
    for event in stream:
        match event.type:
            case "thinking":
                print(event.thinking, end="", flush=True)
            case "text":
                print(event.text, end="", flush=True)
```

Events of type `"thinking"` carry the titles in `event.thinking`. Events of type `"text"` carry the answer in `event.text`.